**Q: Our gateway only has an internal hostname. If I pick Skip the check in Claude Tag, I can register it anyway, right?**

No. **Skip the check** bypasses the gateway connection check, but the console can't register a private address even with the check skipped. You'll see "That host name only works inside a private network. Enter a host name that is reachable from the internet."

In Claude Tag's **Federated agent access**, neither a gateway address nor an authorization server's token endpoint can be any of these:

- an IP address
- a private-network name
- an Anthropic-owned host
- a host cloud providers use for token exchange

Enter the public address the service answers on, for example `https://gateway.example.com` or `https://auth.example.com/oauth2/token`.